**Troubleshooting `allowModsToOverrideDenyRules` in Claude Code**

The `sec-default` mod holds permission verdicts over the plugins a person installs unless managed settings set its option `allowModsToOverrideDenyRules` to `true`. These questions cover cases where the option and its notices cause confusion.

*The option sits in the Windows `HKCU` hive. Why do the rules still hold?* When the only policy is a document the person can write themselves, no administrator composed it, and sec-default does not take the option from it. What that policy holds stays held; it simply cannot grant anything.

*Does a remote policy count?* It counts only after the server has confirmed it this session. Until then it is treated the same way: it holds, but does not grant.

*One managed source sets the option and it is still ignored. Why?* With several managed sources, the mod takes an option only where `administratorPolicy` says so as well, and it also holds what `administratorPolicy` holds. In a Cowork cloud session, the option is set aside in the settings the organization serves.

*Does the option govern anything besides `tool.check`?* Yes. It also covers `tool.judge`, which fires where auto mode is about to ask its classifier and where an allow could win what `tool.check` held. The mod uses the same two runs there. A person's plugin's allow never replaces the classifier, even at a dialog, since the event does not say whether a server's ask rule or a classic hook's ask lies behind it.

*Why does a notice name no rule?* Only the kinds `deny rule` and `ask rule` carry a rule and the phrase `in your settings`. The others are `<event> hook's ask`, `<key> setting's ask`, `<plugin>'s ask`, `ask cap`, `permission prompt` (an ask naming nothing) and `refusal` (a deny naming no rule). A name like `audit+easy` denotes plugins run as one batch.